`component-patterns.md` is a reference file inside the plugin-structure skill, which belongs to the plugin-dev plugin in Anthropic's `claude-plugins-official` GitHub repository. Its title is "Component Organization Patterns," and it sets out advanced patterns for organizing the components of a Claude Code plugin, such as commands, agents, skills and hooks. It sits in the skill's `references` folder:

```
plugins/plugin-dev/skills/plugin-structure/references/component-patterns.md
```